Incorrect types, along with other unexpected or undefined behavior, are the risk of changing the API version that the Anthropic TypeScript SDK reports to the Claude API. Each major version of the SDK has an API version that it sends automatically, so ordinary code leaves it alone. When a different value is needed, pass request options as the second argument and set the `anthropic-version` header there.

```typescript
const client = new Anthropic();

const message = await client.messages.create(
  {
    max_tokens: 512,
    messages: [{ role: "user", content: "Summarize this idea" }],
    model: "claude-opus-5-6"
  },
  { headers: { "anthropic-version": "My-Custom-Value" } }
);
```